**Q: I teach classes of about 30, and I heard that Dolly turned quiz marking from a couple of hours into something instant. Have I got that right?**

Yes. According to Anthropic's case study on Dolly, the education platform that uses Claude in Amazon Bedrock, grading quizzes for a class of 30 students used to take teachers 1.5 to 2 hours. With Dolly it became instant, and each student received detailed feedback. Dolly co-founder and CTO Owen Morgan put it this way: "What used to take hours now happens in seconds." The case study reports a separate gain for student reports, where AI-generated narrative summaries cut report writing time by 50%.